**Thread versus workspace in Claude Tag**

Claude Tag pairs a Slack thread with an isolated workspace behind it, and only the thread is durable. Whatever Claude posts to the thread or pushes to a branch survives idle recycling. Files that exist only in the workspace do not survive it. To preserve work in progress, reply in the thread:

```text
Post the draft to the thread, or commit and push what you have, then keep going.
```